When Claude Code misbehaves with your screen reader, your magnifier or your terminal, the next step is to file an issue whose title names the assistive technology you use. A VoiceOver user who finds that some output isn't read correctly would put "VoiceOver" in the title line. Such reports go to the Claude Code issue tracker on GitHub, located at https://github.com/anthropics/claude-code/issues.